On her first week at a veterinary scheduling company, a developer is handed a ticket: have Claude's stored data encrypted with the key the company already keeps in its cloud account. She assumes this is a default she merely has to configure.

The feature she wants is customer-managed encryption keys (CMEK), where Anthropic encrypts certain data at rest using a key the customer created in AWS KMS, Google Cloud KMS, or Azure Key Vault. CMEK is optional on Claude products, and two things come before any key setup. The organization has to be eligible, and someone has to contact the Anthropic account team to get CMEK turned on. Her first task is therefore a message to that account team. The setup itself also needs the right role, which on Claude Platform is Organization Admin.